**One of my Claude Code project threads says it added a repo "to this thread only." I assumed that meant the repo was now part of my project, but the next task didn't have it. Is something broken?**

Nothing is broken. In Claude Code Projects (public beta), a cloud thread whose task needs a repository the project lacks can add it to itself, and the note you saw marks that. The addition applies to that one thread, so the next thread starts without the repository.

The clone also happens partway through the task, which means that repository's `CLAUDE.md` wasn't present when the thread started. If you want every cloud thread to begin with the repository and its `CLAUDE.md`, add it to the project in **Project settings > Environment**, or ask Claude in the project conversation to add it to the project.